In her rollback notes, the maintainer of a knitting-pattern generator finds the value that a setting had before she changed it to `0`. Her stack is self-hosted Claude Managed Agents on Docker Compose, and the setting is `CMA_SANDBOX_WORKSPACE_KEEP`. It controls idle cleanup, the deletion of a session's `/workspace` files after a set idle time.

She now runs a release newer than 0.17.x, and her usual idle limit has passed since the last restore, so cleanup can resume. First she copies the session files that she wants, because sessions past the limit can lose them within minutes of applying it.

In the running release's `.env`, she sets `CMA_SANDBOX_WORKSPACE_KEEP` to the noted value. Had she added the line only for the rollback, she would delete it instead; the default limit is 7 days. With no session running, `docker compose up --build -d` applies the change.